Luis asked Claude for an Excel workbook with color-coded priorities and totals that calculate automatically. What he sees in the chat looks like a plain table, so he begins typing a complaint that the colors and formulas are missing.

He should open the file first. When Claude creates an Excel spreadsheet, the chat preview shows only the basic table structure. The working formulas, formatting, color-coded cells, and typography are in the actual spreadsheet and may not appear in chat. Luis downloads the file and opens it to see the full sheet with all formatting intact. Any changes that he requests from Claude afterward are then based on the real workbook.